**Choosing raw data memory modes per media type in the Zoom Video SDK for Linux**

Video, screen share and audio do not use one common memory mode setting for raw data in the Zoom Video SDK for Linux. A C++ application picks a `ZoomVideoSDKRawDataMemoryMode` value for each of them at initialization. The video value goes in `videoRawDataMemoryMode`, the share value in `shareRawDataMemoryMode` and the audio value in `audioRawDataMemoryMode`, all fields of the `ZoomVideoSDKInitParams` struct that `initialize` receives.

```cpp
void setModes(ZoomVideoSDKInitParams& params,
              ZoomVideoSDKRawDataMemoryMode video,
              ZoomVideoSDKRawDataMemoryMode share,
              ZoomVideoSDKRawDataMemoryMode audio) {
    params.videoRawDataMemoryMode = video;
    params.shareRawDataMemoryMode = share;
    params.audioRawDataMemoryMode = audio;
}
```